Appointment reminders at a chain of veterinary clinics are drafted by Claude, and the developer remembers seeing a Claude model name that ended in a date. She assumes every model needs such a suffix and spends an afternoon hunting for the dated form of Claude Opus 5.6.

None is listed. The Claude API takes an alias, the short undated model name, as the model ID in a request, and Anthropic recommends aliases wherever they are available. For Claude Opus 5.6 the value is `claude-opus-5-6`. Among the 18 current models, only Claude Haiku 4.5 also has a separate dated full ID, `claude-haiku-4-5-20251001`, and even there the alias `claude-haiku-4-5` is the one to use. Making up a date is risky, since guessed or constructed IDs cause API errors. The Python SDK confirms an alias:

```python
m = client.models.retrieve("claude-opus-5-6")
print(m.id, m.display_name)
```